Content area boundaries on a PowerPoint slide depend on exactly where the template's placeholders sit. To find out, python-pptx can open the file and visit each placeholder of each layout, collecting `placeholder_format.idx`, `placeholder_format.type`, `left`, `top`, `width` and `height`.

```python
from pptx import Presentation

prs = Presentation(template_path)
for idx, layout in enumerate(prs.slide_layouts):
    print(f"\n[{idx}] {layout.name}:")
    for ph in layout.placeholders:
        try:
            ph_idx = ph.placeholder_format.idx
            ph_type = ph.placeholder_format.type
            left = ph.left / 914400
            top = ph.top / 914400
            width = ph.width / 914400
            height = ph.height / 914400
            print(f"    idx={ph_idx}, type={ph_type}")
        except:
            pass
```

This is the analysis step of ppt-template-creator, a skill in Anthropic's anthropics/financial-services GitHub repository, which labels precise position extraction as critical.